**Materiality tiers in the reg-feed-watcher skill**

The reg-feed-watcher skill belongs to the regulatory-legal plugin in Anthropic's claude-for-legal GitHub repository. It pulls regulatory feeds and then, in Step 2 (Classify), gives each item a materiality tier, a ranking of how much attention the item deserves. The tier comes from matching the item against the threshold stored in `~/.claude/plugins/config/claude-for-legal/regulatory-legal/CLAUDE.md`.

Several item types sort mainly by what they are. A final rule is usually "always material". A proposed rule, or NPRM, is usually "review-worthy", and its comment deadline is always logged. Guidance is review-worthy. A speech, blog or statement is FYI or is skipped, as the threshold dictates.

Two types need a closer look at content. An enforcement action is material when it matches the user's sector, review-worthy when it matches a related practice, and FYI or skip when it matches neither. A settlement earns review-worthy status through a novel theory or a big number, while a routine one is skipped.

Pre-rule items form a separate branch. These are the ANPR (Advance Notice of Proposed Rulemaking) and the RFI (Request for Information). The skill describes them as items that don't change the law and impose no requirements yet, so their compliance impact is zero until a rule issues. They still carry real comment deadlines and show where the regulator is heading, which makes them review-worthy for strategy and not for compliance.

From that reasoning follow two instructions. An ANPR or RFI is not to be classified as "always material". It is to be classified as review-worthy if any issue area in the notice touches one of the always-material categories in the user's watchlist. The skill's own illustration is an ANPR on open banking in a fintech watchlist.